**One email address stands between a tester and sign-in**

You recruit someone to try signing in with Claude (beta) on your product, and the attempt fails. Open your OAuth app's **Settings** tab in the Claude Console and read the value of **Who can link**. A value of **Test users only** points to the remedy: that person's email address has to go on the app's **Test users** list.